**Q: I've been building a browser video app on Zoom's Video SDK, and now the designers want our logo drawn onto each user's camera feed before it goes out. Does the SDK give me any hook for editing the picture?**

It does. The Zoom Video SDK for Web has a `VideoProcessor` class that lets a developer intercept and modify video frames before transmission. The Video SDK Web reference in the partner-built Zoom plugin describes it as the tool for custom overlays, effects, face detection and more, and logos appear among the overlays it lists.

You extend `VideoProcessor` in a video processor worker and implement `processFrame()`, the method that modifies each frame. Zoom's API page for the class is at https://marketplacefront.zoom.us/sdk/custom/web/classes/VideoProcessor.html.